**Finding out who disabled an Anthropic telemetry destination**

An OpenTelemetry destination, the OTLP/HTTP endpoint to which an Anthropic organization's workspace spans are delivered, can be disabled either by a caller or by the API. To learn which of the two did it, and the cause when it was the API, users of the public-beta Anthropic Terraform provider can look at one read-only attribute on the `anthropic_beta_telemetry_destination` resource:

```
state.disabled.reason
```

Terraform does not change the destination's `state`. When the API was the one that disabled it, the destination can be enabled again through the Console or the API.